To save connections, the developer of a wine-pairing menu builder hoped that one feed would carry live typing from the lead agent and from the helpers handling each course. The lead agent's text flows in, while the helpers' text never does.

That is how Claude Managed Agents (beta) scopes previews, the text deltas a client requests with `event_deltas[]`. In a multiagent session each agent has a thread with its own event stream. On the session-level stream the parameter previews the primary thread, where the coordinator works, and nothing else. A child thread's previews are never cross-posted there, whatever parameters are passed.

Watching the dessert helper live means opening that helper's own stream:

```
GET /v1/sessions/{sid}/threads/{tid}/stream?event_deltas%5B%5D=agent.message
```

Each course shown live needs a connection of its own. Even there, only plain assistant text is previewed, not the helper's report to the coordinator.